**Decision guide: the workshop breakout or the cookbook chief of staff example?**

Anthropic publishes two chief of staff agents, in two repositories.

**Option A: the agent-sdk-workshop breakout.** Found under `02-breakouts/chief-of-staff`, this is a hands-on exercise in building an agent that looks after an executive's calendar, readies meeting briefings and drafts communications. Its story is fixed: a startup CEO faces a board meeting tomorrow, and you are the chief of staff. The agent's task is to pull the right information into output that the CEO can use after 90 seconds of reading, avoiding 20 minutes of back-and-forth. Your edits go into one file, `config.py`, where you adjust the enabled tools and sub-agents (helpers the main agent delegates to) and the system prompt.

**Option B: the claude-cookbooks example.** The `chief_of_staff_agent` example in anthropics/claude-cookbooks is the more elaborate of the two. It includes financial modeling sub-agents and compliance checks. Its address is https://github.com/anthropics/claude-cookbooks/tree/main/claude_agent_sdk/chief_of_staff_agent.

**Matching the option to the goal**

| Your goal | Choose |
|---|---|
| Practice choosing components and editing a system prompt | Workshop breakout |
| Work against a ready-made board meeting scenario with a reading-time target | Workshop breakout |
| See financial modeling handled by sub-agents | Cookbook example |
| See compliance checks in a chief of staff agent | Cookbook example |

Someone who wants both should begin with the breakout, because the workshop presents the cookbook example as worth studying after the workshop.